Kenji maintains build scripts for a retailer on Claude Platform on AWS. One script must fetch a repository, file or memory store attached to an agent session. He has AWS credentials in his environment and is unsure where an Anthropic API key would go.

The curl example for Get Session Resource (Managed Agents beta) on Claude Platform on AWS uses no Anthropic API key. It authenticates with AWS SigV4, which signs the request using AWS credentials:

```bash
curl https://aws-external-anthropic.$AWS_REGION.api.aws/v1/sessions/$SESSION_ID/resources/$RESOURCE_ID \
    -H 'anthropic-version: 2026-10-21' \
    -H 'anthropic-beta: managed-agents-2026-04-01' \
    --aws-sigv4 "aws:amz:$AWS_REGION:aws-external-anthropic" \
    --user "$AWS_ACCESS_KEY_ID:$AWS_SECRET_ACCESS_KEY" \
    -H "x-amz-security-token: $AWS_SESSION_TOKEN" \
    -H "anthropic-workspace-id: $ANTHROPIC_AWS_WORKSPACE_ID"
```

The access key ID and secret go to `--user`, joined by a colon. The session token goes in `x-amz-security-token`, and the workspace ID is sent in the `anthropic-workspace-id` header.